How long can a retry wait? Hamid is tuning the job scheduler of a genealogy research service, which disconnects departing customers from their Claude organizations and spaces failed attempts up to 48 hours apart.

For one kind of request in Claude Platform OAuth (a Beta Service, so behavior can change), that gap is too long. When a call to `https://auth.claude.com/v1/oauth/revoke` names a `user_profile_id`, meaning all of the app's connections on one user profile, and fails with `503`, retry it within a day. A later retry still ends the connections that are active. However, it no longer revokes what's left of connections the failed call ended, such as their OAuth tokens.

A request that names a `connection_id` (an `ocon_` ID) can be retried at any time. If Hamid's job misses the one-day window, it should send each stored `connection_id` in its own request.